**Design note: keys, signatures and lifetime for Claude Enterprise MCP tunnel certificates**

This note records the cryptographic choices for a team that brings its own certificates to an MCP tunnel in Claude Enterprise. Two certificates can be involved: the certificate authority (CA), and a server certificate if the team issues one itself.

The CA's permitted key changes with the certificate option in use.

| Certificate | Case | Permitted key |
| --- | --- | --- |
| CA | "Your own CA" option | ECDSA only, no passphrase |
| CA | "Your own server certificate" option | RSA of 2,048 bits or more, or ECDSA |
| Server | Issued by the team | RSA of 2,048 bits or more, or ECDSA, no passphrase |

Every ECDSA key in the table is limited to the named curves P-256, P-384 and P-521.

**CA key: ECDSA P-384, no passphrase.** P-384 is the recommended curve for a new CA. ECDSA also works under both options, while an RSA CA would be usable only with "Your own server certificate".

**Server key: ECDSA P-256, stored without a passphrase.** A 2,048-bit RSA key would be equally acceptable. A passphrase would not be, for either algorithm.

**Signatures: SHA-256 or stronger.** One floor covers the CA certificate and the server certificate alike, so the team uses a single setting for both.

**Lifetime.** The CA must be within its validity period under any option. "Your own CA" adds a margin, requiring that more than 90 days remain. A CA with exactly 90 days left therefore falls short under that option.